An IT administrator at a logistics company, Olumide, discovers that engineers have been emailing each other a file of Claude Code instructions. At least four versions are circulating, and new hires rarely receive any of them.

The file is a skill: guidance in a SKILL.md file that Claude Code reads automatically when a request matches. Email is unnecessary, because Claude Code skills can be shared through four routes: project repositories, plugins, enterprise managed settings, and custom subagents. Olumide can have the skill placed in a project repository for the team that works on that project, or consider enterprise managed settings since he administers the tool for the company. Plugins and custom subagents are the remaining two options. The Claude Academy course "Introduction to agent skills" teaches sharing through all four routes.